It is Amara's first week at a new job, and she has been pointed at a large repository she has never seen. She can't tell which files matter or how the parts depend on each other, so she wouldn't know which ones to show an assistant.

Claude Code, Anthropic's coding product, covers this under code onboarding. Anthropic says it maps and explains large codebases in a few seconds. It uses agentic search to understand project structure and dependencies, without the user having to manually select context files.

Amara can simply ask. Anthropic's Claude Code product page demonstrates with the prompt "I'm new to this codebase. Can you explain it to me?" In that example, about the open-source whiteboard application Excalidraw, the answer lays out the project's purpose, architecture, key features and technology stack.